**Why might the same person end up with two accounts after signing in with Claude on our website and then again through our connector?**

Check whether the website and the connector use different OAuth apps in the Claude Console. Every app assigns a person its own identifier, the `sub` value. With two apps, one person arrives under two different `sub` values, and that can produce two accounts in your product.

The recommended setup is a single OAuth app shared by your product and your connector, so the person carries the same identifier through both routes. A separate app is intended for your test server. Signing in with Claude is in beta, so its behavior can change.